**Briefing: the Turkish Airlines app in the Claude marketplace**

Turkish Airlines has a listing in the Claude marketplace on claude.com, at claude.com/marketplace/plugins/turkish-airlines. The listing calls the product "the official Turkish Airlines MCP App" and sums it up with the tagline "Search flights, plan trips, and manage bookings". A user adds it through the button labeled "Add to Claude", which opens in a new tab.

*What it does.* According to the listing, the app brings several travel tasks directly inside Claude. A user can search for flights and compare them, and can check a flight's live status. The app also looks up the details of a booking and its baggage allowance, offers city guides to browse, and lets the user discover promotions.

*What it contains.* The app's functions appear under the heading "Tools", where eight are named:

1. `flight-status`
2. `flight-status-by-route`
3. `search_flights`
4. `search_inbound_flights`
5. `get_city_guide`
6. `get_airline_promotions`
7. `get_booking_details`
8. `get_booking_baggage_allowance`

The names follow two spelling patterns. The two status tools separate their words with hyphens, and the other six use underscores. Among those six, two begin with `search_` and four begin with `get_`, and two of the `get_` tools carry the word `booking` in their names.